**24 tools for working with forms in Claude**

Twenty-four tools make up the list published for one form-building plugin in the Claude marketplace. Among the names are `create_new_form` and `publish_form`, along with `load_form`, `list_forms` and `set_form_title`. Two further entries, `list_workspaces` and `update_settings`, are named for workspaces and settings. The plugin that offers this set is Tally, listed under the tagline "Create beautiful forms".